**`parent_thread_id`: null or non-null**

`parent_thread_id` is null on the primary thread of a Claude Managed Agents (beta) multiagent session and non-null on child threads. In the Python SDK, `client.beta.sessions.threads.list(session.id)` lists the session's threads, and testing the field against `None` keeps the children.

```python
child_threads = [
    thread
    for thread in client.beta.sessions.threads.list(session.id)
    if thread.parent_thread_id is not None
]
```